**Q: Could someone give me a working curl command to see if a connector is blocked in our Claude Enterprise organization?**

This calls Get Connector Request Block in the beta Connectors API:

```bash
curl https://api.anthropic.com/v1/organizations/connector_request_blocks/$DIRECTORY_CONNECTOR_ID \
    -H 'anthropic-version: 2026-10-21' \
    -H 'anthropic-beta: ce-connectors-2026-09-16' \
    -H "Authorization: Bearer $ANTHROPIC_API_KEY"
```

Set `DIRECTORY_CONNECTOR_ID` to the connector's `mcpd_`-prefixed directory listing ID. The key must be an Admin API key with `read:connectors` or `read:org_audit`, or a Compliance Access Key with `read:compliance_org_data` (accepted only while the Compliance API is enabled). An unblocked connector returns `404`, and so does a request without the beta header. Only Claude Enterprise organizations have the Connectors API. Claude Platform (Claude Console) organizations and those with HIPAA readiness enabled do not.